`Run /reload-plugins to apply.` in a Claude Code plugin install summary means the plugin needs a reload. The panel closes and Claude Code performs that reload for you. The exception is a reload that would invalidate the prompt cache: Claude Code then warns you and leaves the plugin pending. To activate it anyway, at the cost of one uncached request, run:

```text
/reload-plugins --force
```